A small agency ships the same language-practice app for iPhones and Android phones, both with Zoom calls built in. Its mobile lead wants each version to keep a record of SDK activity so that bugs can be diagnosed. Per the Zoom plugin's "SDK Logs & Troubleshooting" reference in Anthropic's knowledge-work-plugins repository, both mobile SDKs turn logging on through their initialization parameters, with different classes. On iOS, a `MobileRTCSDKInitParams()` object gets `enableLog` and a file name prefix:

```swift
let initParams = MobileRTCSDKInitParams()
initParams.enableLog = true
initParams.logFilePrefix = "zoom_sdk"
```

Android uses `ZoomSDKInitParams` and sets `logSize`, which is measured in MB, so the value below means 5 MB:

```kotlin
val initParams = ZoomSDKInitParams().apply {
    enableLog = true
    logSize = 5 // MB
}
```